A founder doing his own books has his exchange keys ready and expects a form to paste them into. With the tres-wallets-upload skill from the TRES Finance plugin for Claude Code, no form appears at this stage. Step EX-3 tells Claude not to render an HTML widget and to ask in plain conversation, either one field at a time or all at once in a single prompt. The skill's template reads:

```
To connect <Exchange Name>, I need the following:

**Account Name** (required) — a friendly name for this account in Tres
**API Key** (required)
**API Secret** (required, will be stored securely)
**Tags** (optional) — comma-separated tags

Please provide these values. Keep API secrets private — do not share them in public channels.
```

He must supply an account name, an API key and an API secret, and he may add comma-separated tags. The prompt also warns him to keep API secrets private and out of public channels.